**Actions keep showing `Blocked`, then I get "Auto mode’s safety check was unavailable". Meaning?**

In Claude Desktop on third-party (3P) with an LLM gateway, `Auto mode’s safety check was unavailable` and `Auto mode is unavailable` both appear after actions that show as `Blocked`. They mean the session is unable to read the verdicts from the provider's Auto mode review.

For the fix, go to the guidance on Auto mode check results in the diagnostic report and follow the `server_unrecognized_result` row. One exception applies: if Code shows `Connection problem` cards instead, or a task first shows `API Error: Connection lost mid-response`, the responses are ending before the verdicts arrive, which is a streaming and timeout problem.